**The matter-workspace skill: no output routing, no cross-matter judgment**

The matter-workspace skill in Anthropic's claude-for-legal product-legal plugin does not auto-route outputs. The substantive skill, the one doing the legal work, decides where to write; matter-workspace tells it which matter folder is active, not what to put in it. A matter is one client engagement. The skill also does not decide whether cross-matter access is appropriate. It reads the `Cross-matter context:` flag in the practice-level CLAUDE.md and obeys it.